**Quality register record (claude-for-manufacturing)**

The quality register record is a handoff contract in the claude-for-manufacturing plugin, part of Anthropic's claude-plugins-official GitHub repository. A handoff contract defines the shape of data that one skill emits and another consumes. At contract version 1, this one defines a single row of the quality register. Two skills emit it. `ncr-writeup` creates the row, updates it, and closes it when the user says to. `root-cause-capa` adds the investigation fields. Each row states its version in a required integer field:

```yaml
contract_version: 1
```